"Extract PDF text" is a sample Agent Skill section that shows concise writing in Python. The good version, at approximately 50 tokens, names pdfplumber in one line and gives the code:

````markdown
## Extract PDF text

Use pdfplumber for text extraction:

```python
import pdfplumber

with pdfplumber.open("file.pdf") as pdf:
    text = pdf.pages[0].extract_text()
```
````

The bad version runs to approximately 150 tokens. It defines the PDF format, argues for pdfplumber over other libraries and mentions installing it with pip, which makes it too verbose. The short form assumes Claude already knows about PDFs and libraries.